Remote Claude Code limits repository access to a single place: the repository where you initiate the Claude Code session. Connecting a repository is not enough for Claude to access it. If you have connected three repositories and start a session in one of them, Claude accesses that one and does not access the other two, since no session has been started in them.